Ten seconds is both the default and the ceiling for getting a verdict on a file, and the time needed to send the file frame uses up part of it. If the frame is large and the link to the AI security server is slow, the check may time out. In Inference hooks, available only to Claude Enterprise organizations, this limit is named **File verdict timeout (ms)**; it can be set anywhere from 1 to 10,000ms, separately from the prompt and tool call timeout.